The head of legal at a regional travel agency has nothing on paper about AI and little time. Of everything she could write down, which pieces matter first?

For a user with no seed documents (no AI policy, prior assessment, vendor agreements, inventory or tool list), the cold-start-interview skill of Anthropic's ai-governance-legal plugin, in the claude-for-legal repository, names two priorities. The first is use case red lines, the AI uses that get an automatic no, because the triage skill needs them to work correctly; /use-case-triage checks proposals against the red lines before doing anything else. The second is vendor positions, so that the next agreement that comes in can be reviewed. The skill has Claude offer to build both from scratch: "We can build those from scratch in the next 20 minutes if you want." She can accept that offer or leave it.